**add_user_message and add_assistant_message for multi-part content (Python, Claude on Amazon Bedrock)**

`add_user_message` and `add_assistant_message` are Python helper functions you write to append turns to the `messages` list sent to Claude on Amazon Bedrock. To support tool use, each one checks `isinstance(content, str)`. A string is wrapped as a single text part; anything else, such as a list of parts containing a `toolUse` entry, is stored unchanged.

```python
def add_user_message(messages, content):
    if isinstance(content, str):
        user_message = {"role": "user", "content": [{"text": content}]}
    else:
        user_message = {"role": "user", "content": content}
    messages.append(user_message)

def add_assistant_message(messages, content):
    if isinstance(content, str):
        assistant_message = {"role": "assistant", "content": [{"text": content}]}
    else:
        assistant_message = {"role": "assistant", "content": content}
    messages.append(assistant_message)
```